**Q: Which tools does the Type plugin give Claude for working with apps?**

Type's Claude marketplace listing says the plugin can build apps and dashboards in a Type workspace, and it names sixteen tools with the `type_apps_` prefix:

```
type_apps_checkout
type_apps_deploy_development
type_apps_get_access
type_apps_get_build
type_apps_get_publish_approval
type_apps_list
type_apps_logs
type_apps_prepare
type_apps_publish
type_apps_publish_first
type_apps_resolve
type_apps_resolve_session
type_apps_save_source
type_apps_scaffold
type_apps_set_access
type_apps_share
```

Some names are easy to confuse. `type_apps_publish`, `type_apps_publish_first` and `type_apps_get_publish_approval` are three separate tools. Likewise, `type_apps_resolve` and `type_apps_resolve_session` are listed individually, as are `type_apps_get_access` and `type_apps_set_access`.